**Q: Why would a plugin about brand *voice* search Figma? Isn't that a visual design tool?**

The reasoning in the discover-brand skill of Tribe AI's Brand Voice plugin for Claude Cowork is that visual brand elements inform voice and tone indirectly, so the brand design systems kept in Figma are worth searching. To find the relevant files, the skill uses these file queries:

- "brand design system"
- "design tokens"
- "brand kit"
- "style guide"
- "component library"

The link to voice is an indirect one, which is how the skill itself describes it.